Census lookups in a family-history app can return every record for a whole county. The developer, who runs the research agent on Claude Managed Agents, has written a wrapper that chops long tool results at a fixed length, and ancestors near the end of the list keep disappearing.

Claude Managed Agents began handling oversized results itself on May 19, 2026. An output exceeding 100k characters, about 25k tokens, was automatically spilled to a file in the sandbox. The rule covered both `agent_toolset` tools and MCP tools.

The model received a truncated preview together with the file path, and it could read the full content from that file. For the genealogy agent, this meant the wrapper could be removed: a huge county listing stayed complete on disk, and the records past the preview remained reachable.